**A popular system prompt copied by several companies**

Several companies might paste the same public system prompt into their Claude API requests, and none of them would read a cache entry that another had written. Caches stop at the organization boundary, and on some platforms they also stop at the workspace boundary inside an organization. Within those limits, a hit still demands an identical prompt. Prompt caching enforces that match through its cache key, which is generated by cryptographically hashing the prompt as far as the cache control point.